**Q: I'm about to build a Zoom meeting feature into an iPhone app. Does the Zoom plugin for Claude have anything for iOS, and what does it cover?**

Yes. The partner-built Zoom plugin in the GitHub repository anthropics/knowledge-work-plugins includes a Meeting SDK iOS Guide, at `partner-built/zoom-plugin/skills/meeting-sdk/ios/ios.md`. Its scope is iOS integration of Zoom's Meeting SDK across four areas: initialization and authentication, the default UI and custom UI options, joining and starting meetings, and in-meeting features, meaning what the app offers once a meeting is underway. The plugin as a whole is a Claude plugin for planning, building and debugging Zoom integrations, and this guide is its iOS Meeting SDK reference.